A consultant on Windows presses her usual key combination to switch her coding assistant's mode, and nothing happens after an update. She also reaches Claude through Vertex for one client and works in VS Code, so she checks what else changed.

Claude Code 2.0.31 explains the dead shortcut. On the Windows native installation, mode switching moved to shift+tab instead of alt+m.

Two more items in that release apply to her. On Vertex, it added support for Web Search, limited to supported models. For VS Code, it listed a configuration for including .gitignored files in file searches:

```
respectGitIgnore
```

This setting defaults to true. The same configuration had already been listed as added in Claude Code 2.0.30, one version earlier.